Whether a member of a Claude Enterprise organization can take a given action in organization settings depends on a single thing that every member has, which is a role. An organization can define custom roles of its own or use the four that are built in: User, Admin, Owner, and Primary Owner. Because what each built-in role can do changes over time, an administrator should confirm it against the up-to-date capability matrix in the help article titled Roles and permissions.